**Keycloak for local MCP authorization testing**

Keycloak is an authorization server that you can run on your own machine to test Model Context Protocol (MCP) authorization. It has experimental support for Client ID Metadata Documents (CIMD), where a client's ID is the URL of a hosted JSON document, and for resource indicators. Start it with this flag to enable both:

```
--features=cimd,resource-indicators
```

Two setup steps remain afterward. You have to create a client policy for CIMD, and you have to add your MCP server's URL to its resource indicator allow list.